**I'm cataloguing the integrations our team uses with Claude. What are the exact names of the meeting-related tools in the Meeting.ai connector?**

Ten tools in the Meeting.ai connector for Claude carry the `meetings_` prefix. Its Claude marketplace listing names them as follows:

```
meetings_create
meetings_export
meetings_notes
meetings_search
meetings_share
meetings_stop
meetings_tag
meetings_transcript
meetings_transcript_search
meetings_update_notes
```

Some names are close enough to confuse in a catalogue. `meetings_search` and `meetings_transcript_search` are separate tools, as are `meetings_notes` and `meetings_update_notes`, and `meetings_transcript` is its own entry apart from `meetings_transcript_search`. These ten meeting tools are the largest share of the connector's 17 tools, with the other seven falling under the contacts, drive and workspace prefixes.